# Choosing a grader for a Claude Code plugin eval: files, rubrics and references

A grader is a pass/fail check that `claude plugin eval` (Claude Code v2.1.269 or later) applies to each run of a test case. Its `type` is one of `regex`, `tool_used`, `tool_order`, `file_exists`, `llm` or `baseline`. Start from the question you want answered.

| Question | Type |
| :- | :- |
| Does some text appear, or not appear? | `regex` |
| How many times was a tool called? | `tool_used` |
| Did one tool call come before another? | `tool_order` |
| Did Claude create a file? | `file_exists` |
| Does the result meet a rubric? | `llm` |
| Is the run as good as a reference run? | `baseline` |

**Pick `file_exists` when creation is the outcome.** It compares a `path` glob with the files Claude created, and it passes on a match. With `exists: false` it passes when nothing matches. Only files created during the run count, so it can't confirm a file that was already there.

**Pick `llm` when quality needs judgment.** It takes `criteria` (the rubric) and `focus` (what the judge sees). A judge model votes three times, and two or more PASS votes pass the grader. When the grader is a `.md` file, the body of the file serves as the criteria.

**Pick `baseline` when you have a good run to compare against.** It takes `criteria` and `baseline_file`, a `.jsonl` reference transcript in the case directory. It passes when a judge finds that the run satisfies the criteria at least as well as the reference does.

Cost can settle a close choice. Every judge grader is a real model call on your account and counts against your plan's usage or your API bill.